Specifying a schema is part of defining a tool for Claude, and enforcing that schema is a separate matter. A developer with an order lookup tool, for instance, may want a guarantee mechanism that applies to the inputs Claude passes when it calls the tool. Claude Platform has a feature whose purpose is to enforce that Claude's tool inputs comply with JSON Schema, and its name is strict tool use.